**Delivering Claude Code policy on Windows without `HKLM` write access**

Windows MDM or Group Policy delivery puts Claude Code's managed policy in `HKLM`, the machine-level registry key. An administrator who lacks the ability to write there has another registry option with the same timing: a read when Claude Code starts, followed by a check for changes each 30 minutes. That alternative stores the managed settings as an `HKCU` registry value.